Ingrid, a physiotherapist, found her work history in a response from Claude and contacted Anthropic with screenshots and the prompt. She has now read the reply and feels it did not deal with her concern. She wonders whether the matter ends there.

It need not. A person who feels Anthropic has not adequately addressed a privacy rights request, including one about personal data in training data or in a Claude response, has the right to lodge a complaint with their local supervisory authority. That is Ingrid's next step if she wants to take it further. It helps her to know the background as well: privacy rights are not absolute, and Anthropic may decline a request for a lawful reason, such as a public interest in the information staying available.